**Incident review (illustrative): the move to `bedrock` that raised no errors**

*Background.* A team ran self-hosted Claude Managed Agents with `inference.provider` set to `anthropic`, the Claude API. Its pricing-research agent used Claude Opus 5, set `speed` to `"fast"`, pinned a region with `inference_geo`, and listed `web_search` and `web_fetch`. Web tools were turned on for the server. The team changed the provider to `bedrock`.

*What was observed.* The agent kept running, and its definition looked unchanged. Its reports, however, stopped drawing on web pages, and replies arrived more slowly.

*Causes.* Three features had stopped applying, each without an error.

1. Neither web tool works with `bedrock`. Both work with `anthropic`, `foundry`, and a `gateway` (the team's own model gateway) in the `anthropic-messages` format, and `vertex` offers `web_search` alone. On an unsupported provider or format, the agent runs without the tool while its definition still lists it.
2. Fast mode is off by default on `bedrock`. The server no longer accepted it for the model, so the existing agent ran at standard speed.
3. The pinned region was still displayed, but the server ignored it once it left `anthropic`.

*Fix.* The team restored web access through an MCP server. A custom tool would have served equally, since custom tools, MCP tools, and the tools that workers run are available with every provider.

*Process change.* Any proposal to choose or switch among `anthropic`, `bedrock`, `vertex`, `foundry`, and `gateway` now lists the features that each agent uses and checks each against the target provider, because a missing feature doesn't always cause an error. Gateway proposals state the `format` setting. Reviewers also read the provider's own documentation, as support can vary by model and region.